**What a customer configures in EFS, and what is fixed**

Planning goes faster when the settings of Enterprise Frontier Safeguards (EFS) are sorted by who decides them. EFS is a beta form of Zero Data Retention for eligible organizations, built on customer-owned storage and on review of Safety Cases by the customer's own people.

**Fixed by Anthropic.** Traffic is checked by Anthropic's automated safety monitoring, with no person seeing the content at that step, and there is no way to plug in custom classifiers. Anthropic Human Review isn't a choice either, since it is always off with EFS. The small, specialized Anthropic team that can review monitoring findings does so for workspaces on Anthropic-managed storage that have Anthropic Human Review on.

**Fixed by the platform.** An organization on Claude Models on Google Cloud (Anthropic managed) keeps its bucket in Google Cloud Storage and its customer-managed encryption keys (CMEK) in Google Cloud KMS.

**Open to the customer, with conditions.** The layout inside an AWS account is flexible. Several buckets can be connected from one account as long as each has a CloudFormation stack or Terraform folder of its own. Several Anthropic organizations can share the account as long as each has its own bucket with its own KMS key.

**Open to the customer, once.** Attaching a customer-managed key is the customer's decision, and it can't be reversed. It also switches off some features, so check which ones are turned off before attaching the key to a workspace.